# Decision guide: Microsoft Foundry provider or gateway provider in Claude Desktop on 3P?

An organization that runs its own gateway in front of Microsoft Foundry has two ways to connect Claude Desktop on 3P to it. The choice depends on which credential the gateway needs to see.

**Stay with the Microsoft Foundry provider if the gateway can accept Foundry's own credential.** Set `inferenceFoundryBaseUrl` to the gateway's base URL with its path, such as `https://llm-gateway.example.com/foundry`, and leave `inferenceFoundryResource` in place, because it is still required. The Claude and Code tabs then call the gateway instead of `https://<resource-name>.services.ai.azure.com/anthropic`. The gateway receives whatever Microsoft Foundry would have received:

| Authentication in use | What reaches the gateway |
| - | - |
| API key | The API key |
| Credential helper (an executable that prints the credential) | The helper's output |
| In-app Entra ID sign-in | Each user's Entra ID token, issued for the Azure Cognitive Services audience |

If the gateway validates tokens, it has to accept the Azure Cognitive Services audience.

**Move to the gateway provider if users must sign in against your own API's app registration.** Mapping app roles to gateway policy is the typical reason. In that case, configure the gateway provider with its Entra ID sign-in rather than the Microsoft Foundry provider.

**Plan separately for the Claude add-in for Microsoft 365.** Setting `inferenceFoundryBaseUrl` has no effect on the add-in yet, so its calls still go straight to the Microsoft Foundry resource endpoint. When that traffic must also cross the gateway, follow "Route Foundry direct through your own gateway" in the add-in's setup guide.